**Any side effects I should know before signing in to read flagged messages?** Other scripts on this laptop call Claude during the day.

Yes, those scripts can break. On Claude Platform, the CLI sign-in for the Safety Cases API (beta) sets `flagged-messages` as the active profile for all clients on your computer. The token behind it has the `flagged_messages:read` scope and only reads flagged messages, so any other request sent with it fails.

Plan to undo the sign-in once you've read the Safety Case's messages:

```bash
ant auth logout --profile flagged-messages
```

After that, switch back to the CLI profile you used before. If the laptop has no other profile, run this instead:

```bash
ant auth logout --all
```